A product designer is sketching how a volunteer-scheduling bot should look in Zoom chat. Before drawing anything, she wants the list of building blocks a bot message can contain, so that her mockups can actually be built.

The Team Chat skill of the partner-built Zoom plugin, in Anthropic's knowledge-work-plugins repository, lists ten components for Zoom chatbot message cards, the rich interactive messages sent through the Chatbot API. For display there are `header` (title and subtitle), `message` (plain text), `fields` (key-value pairs), `attachments` (images with links), `section` (colored sidebar grouping) and `divider` (a horizontal line). For interaction there are `actions` (buttons), `form_field` (text input), `dropdown` (a select menu) and `date_picker` (date selection).

Her shift sign-up card could combine a `header`, `fields` for location and role, a `date_picker`, and `actions` for confirming. The skill refers to `references/message-cards.md` for the complete component catalog.